**Picking a subscription style for a non-blocking Claude stream in Java**

What should happen with an asynchronous stream decides the argument you write. If only the chunks matter, a lambda is enough. If failure and completion need code too, supply an `AsyncStreamResponse.Handler`. If the stream should run on threads you chose, put an `Executor` after the lambda. All three are arguments to `subscribe()` in the Anthropic Java SDK, a method of the `com.anthropic.core.http.AsyncStreamResponse` that a streaming call yields after `async()`.

```java
// params is a MessageCreateParams
client.async().messages().createStreaming(params)
    .subscribe(chunk -> IO.println(chunk));
```